A formal governance framework with stakeholder oversight is the Enterprise-tier AI governance capability in Anthropic's guide "Zero Trust for AI agents." Enterprise is the tier that most organizations with significant deployments should target. The framework calls for a cross-functional AI governance committee that includes security, legal, compliance and business stakeholders. It also calls for approval processes for new agent deployments, risk assessment procedures specific to agentic systems, and regular policy reviews.